A dental insurer has a Business Associate Agreement (BAA) with Anthropic and also has Legacy Zero Data Retention (ZDR). A developer there is building an internal build-failure explainer on Claude Platform and wants Anthropic's safeguards program for it. His shortcut is to declare the existing organization free of health data, since his own tool only reads build logs.

He should avoid that shortcut. A company with both a BAA and Legacy ZDR uses Enterprise Frontier Safeguards (EFS, in beta) in a new organization. It shouldn't confirm that its current organization is free of protected health information (PHI), and this applies to both channels: the Verification Portal, Anthropic's site for applying to programs, and the company's account team.

The build-failure explainer therefore belongs in a new organization, subject to the rule that EFS access goes only to organizations that don't process PHI.